Can one field tell "the job just started" apart from "the job is 60 percent done"? The developer of an assistant for a 3D print farm assumed so, and branched on `status` to separate the two kinds of message about a long print.

With async tools on the Claude Messages API, that check can't work. The application answers a slow call right away with a `tool_result` block whose `status` is `"running"`. A progress update, a later result that carries new output while the call continues, has the same `status`.

The code that adds results to `messages` therefore needs another way to tell them apart. In the sample Python loop based on the tutorial "Build an async tool loop", that code is `add_results`. The API doesn't report which calls are running, and the application tracks them itself, so the distinction has to come from the application's own logic.